**Q: My binder has a big greasy patch. How would binder-gauntlet treat that, and what else does it say about surface properties?**

It depends on where the patch is. Item B3 of the binder-gauntlet skill (Anthropic's anthropics/life-sciences repository) reports the largest hydrophobic patch and a SAP-like score separately for the binding face and the rest of the surface, because the interface may be hydrophobic but the free surface should not be.

Item B2 covers charge: pI, net charge at pH 7.4, the largest positive and negative surface patches, and the interface His count as an indicator of pH sensitivity. Item B4 looks for aggregation-prone stretches and low-complexity/poly-ion runs. It uses a sliding-window hydrophobicity/β-propensity heuristic, or a dedicated predictor such as Aggrescan3D, CamSol or TANGO if installed and licensed where required.